A software engineer who has joined a genomics group is asked to code a step that flags cells with unusual values, using cutoffs calculated from each dataset. She needs the exact arithmetic.

The scverse QC guidelines in the single-cell-rna-qc skill, in Anthropic's bio-research plugin, define it with the Median Absolute Deviation (MAD):

```
MAD = median(|X - median(X)|)
Outlier bounds = median ± n_MADs × MAD
```

Here X is a metric's values across cells. She takes the median, measures each cell's absolute distance from it, and takes the median of those distances to get the MAD. The bounds lie n_MADs times the MAD below and above the median. As an illustration, values of 2, 3, 4, 5 and 20 have median 4 and MAD 1, so 3 MADs gives bounds of 1 and 7, and 20 is an outlier. The guidelines describe MAD as robust to outliers.